**`setup renew-cert` as a daily job**

`setup renew-cert` keeps the proxy's server certificate current in a Docker Compose install of a Claude Enterprise MCP tunnel, and you schedule it yourself. Three conditions apply: it runs daily, it runs as a user with access to Docker, and a failure raises an alert. Cron is one way to run it.

```bash
cd /path/to/mcp-tunnel && docker compose run --rm -T setup renew-cert --output=dir:/data --renew-before=720h
```

The single exception is a deployment that uses your own server certificate, which skips this job.